**Self-test: true or false on Claude structured outputs**

Decide on each statement about the Claude API before reading the verdict. Structured outputs make Claude's response follow a JSON schema sent with the request.

**1. When Claude's answer must be an API-ready JSON body, structured outputs are the feature to use.**
True. They are intended for cases where the answer needs the format of an API response and has to match a schema.

**2. Nothing from a structured outputs request is cached.**
False. Eligibility for Zero Data Retention (ZDR) is qualified. Prompts and Claude's outputs are not stored, but the JSON schema is cached for up to 24 hours since last use. Restrictions also apply to Covered Models.

**3. Setting `strict: true` on a tool brings different retention terms.**
False. That setting turns on strict tool use, which shares its grammar pipeline with structured outputs. The qualified ZDR terms match: no stored prompts or outputs, only the schema cached for at most 24 hours after its last use, and restrictions for Covered Models.

**4. In the Anthropic Python SDK, a Pydantic model passed as `output_format` cannot contain an optional list.**
False. The `errors` field below is either a list of `APIError` objects or `None`, with `None` as the default:

```python
from pydantic import BaseModel


class APIError(BaseModel):
    code: str
    detail: str


class APIResponse(BaseModel):
    status: str
    errors: list[APIError] | None = None
```

**5. After `response = client.messages.parse(...)` with an `output_format`, the parsed result is in `response.parsed_output`.**
True. That attribute holds the parsed structured result in the Python SDK.